**Attribute cardinality in Claude Code metrics and events**

Every metric datapoint and event that Claude Code exports through OpenTelemetry carries attributes, which are key-value labels. Cardinality is the number of distinct values that those labels take. Six environment variables decide which attributes Claude Code includes, and they fall into two groups.

Three are on unless you set them to `false`:

- `OTEL_METRICS_INCLUDE_SESSION_ID` adds `session.id`, along with `ccr.session.id` for cloud sessions.
- `OTEL_METRICS_INCLUDE_ACCOUNT_UUID` adds `user.account_uuid` and `user.account_id`.
- `OTEL_METRICS_INCLUDE_RESOURCE_ATTRIBUTES` copies the keys you declared in `OTEL_RESOURCE_ATTRIBUTES` onto metric datapoints and events.

Three are off unless you set them to `true`:

- `OTEL_METRICS_INCLUDE_VERSION` adds `app.version`.
- `OTEL_METRICS_INCLUDE_ENTRYPOINT` adds `app.entrypoint`.
- `OTEL_METRICS_INCLUDE_REPOSITORY` adds the `vcs.*` repository identity attributes and needs Claude Code v2.1.269 or later.

A team that charts usage by Claude Code release and has no use for per-session or per-account labels would override three defaults:

```bash
export OTEL_METRICS_INCLUDE_SESSION_ID=false
export OTEL_METRICS_INCLUDE_ACCOUNT_UUID=false
export OTEL_METRICS_INCLUDE_VERSION=true
```

Despite the `OTEL_METRICS_` prefix, these switches govern events as well as metrics.

Machine identity works differently and is not among the six. Setting `OTEL_RESOURCE_INCLUDE_HOST=1` on Claude Code v2.1.326 or later produces `host.name` (the machine's host name) and `host.id` (its machine ID). Claude Code places those two in the resource block of metrics, events, and traces (beta), and leaves them off the individual metric datapoints.